**How do I hide a few extra files from a single sandboxed run on Windows when my user profile is already granted?**

In Anthropic Sandbox Runtime (srt) on Windows, which is in alpha, the profile read grant lets sandboxed commands read listed directories of your user profile. To narrow that for one session, add entries to `filesystem.denyRead` or `credentials.files` in that session's configuration. Both apply on top of the grant, so a path the grant opened becomes unreadable to that session. Entries in `credentials.files` with `mode: "mask"` count as well, because on Windows a masked file is simply unreadable. The grant itself does not need to be rerun or edited for this.